**Q: Our developers now use in-app cloud sign-in for Claude Code, but our CI runner has to go on using its own cloud credential. I figured I'd put the credential in managed settings and be done. Anything else?**

Add one more thing: those managed settings must also name your organization. For a computer that has to keep its own credentials, such as a CI runner, you set the credential in managed settings together with your organization's ID.

If you leave the organization's ID out, the computer ignores your Enterprise Admin Console completely. This applies when your organization uses in-app Google, Workforce Identity, or Entra ID sign-in, where Claude Code signs developers in to the cloud provider and otherwise refuses each prompt until they have signed in.